Prompt caching in the Claude API divides requests into two roles. The initial request writes to the cache, storing the preprocessing Claude performed on the input. Follow-up requests that include the same content read from the cache and reuse that stored work. In a summarization conversation, for example, the first request about a long text does the write, and a later request asking for a more focused summary does the read.